**`ownedSession()` in the road trip planner**

`ownedSession()`, defined in `src/lib/client.ts` of the road trip planner quickstart (anthropics/claude-quickstarts), is the check run on the session cookie. Every route that takes the cookie calls it before any other API call and refuses the request when it returns null. The check exists because the cookie is browser input while the server's credentials can see every session in the workspace. A new route that touches a session uses it too.